To block repeated sign-in requests, an engineer at a bike-share operator hashes each whole request and invents her own timestamps. She also wants to know which of a customer's teams an agent works under.

The token already carries this. Agents in Claude Managed Agents present a workload authorization grant, a short-lived JWT (beta, available by request), in which Anthropic sets these claims:

| Claim | Value |
| --- | --- |
| `iat` | Issue time |
| `nbf` | Not-before time |
| `exp` | Expiry time |
| `jti` | A unique ID |
| `workspace` | ID of the workspace that the session runs in |
| `platform` | `managed_agents` |

Her authorization server rejects a grant whose `jti` it has already accepted and requires the current time to fall between `nbf` and `exp`. It can narrow access by `workspace`, a value such as `wrkspc_01JwQvzr7rXLA5AGx3HKfFUJ`.